Inference hooks can be narrowed so that the organization's endpoint receives requests only from members whose role grants the Inference hooks inspection permission. Under that restriction, other members' requests are skipped, and so are requests from Claude in Slack conversations and requests tied to no member, for example those made with an API key. The Claude Compliance API reports this setting as `rbac_inclusion_enabled` on `inference_hooks_config_updated` activities from `GET /v1/compliance/activities`. A null there counts as off: the setting was never saved, or the organization does not have it available.